Phrases such as "Sure!" and "Great question" have no place in a conversation summary written with the Claude Cookbook's session memory prompt, and neither does system context that the application will re-inject separately. Recent messages, by contrast, count for more than early ones, because the active context sits at the end of the transcript. The Python recipe "Session memory compaction" gives Claude these instructions on weighting and omission inside the prompt's `<compression-rules>` tags.